**Parking a channel for the off-season**

Tax season is over, and Raúl wants to hide his accounting firm's busy-season Slack channel until January without Claude losing what it learned there.

Archiving the channel in Slack fits, because it deletes no Claude Tag data. Claude Tag is Claude working in Slack, with its own record stored by Anthropic. Claude doesn't respond while the channel is archived, and unarchiving picks its memory, routines, and sessions back up. Deleting the channel would instead remove its sessions, transcripts, and channel memory.

Raúl should check one thing first. If his organization has a retention period, such as the Enterprise plan's **Retention period for Claude Tag sessions**, the channel's sessions can still be deleted once they've been inactive for longer than the period. That setting doesn't delete memory or routines.